**Q: I turned on prompt caching and `input_tokens` dropped sharply. Did my Messages API requests actually get smaller?**

The lower number reflects how tokens are counted. With prompt caching on, `input_tokens` leaves out the cached prefix, the stored part of the request up to the cache point. A request's true input total is three counts added together:

```
input_tokens + cache_read_input_tokens + cache_creation_input_tokens
```

If your logging prints only `resp.usage.input_tokens`, it understates the request once caching is active, so record all three counts. They also carry different prices. On Claude Sonnet 5, reading the prefix costs a tenth of the normal input price and writing it costs 1.25 times that price.